**Reference card: four questions about `input_transformations` on the Claude API**

Preserved thinking ties each thinking block to the content that came before it, and the prefix check verifies that this content hasn't changed. The `input_transformations` array reports what the API did with the thinking blocks in a request.

*When is it there?* Two conditions apply: the request carries `anthropic-beta: thinking-binding-controls-2026-08-01`, and the model supports thinking, as `claude-opus-5-6` does. An empty array says that nothing was dropped and that nothing invalid was let through.

*Where is it?* In a non-streamed response, it sits beside `usage`. In a stream, it is inside the `message` of the `message_start` event. After a mid-stream fallback, the array on the final `message_delta` event is the one that counts.

*What does an entry hold?*

```json
{
  "type": "thinking_dropped",
  "path": "messages.1.content.0",
  "reason": "prefix_binding_mismatch"
}
```

The `path` is always the block's place in the request as you sent it. The position in the 400 error "The block is bound to a different conversation" doesn't carry that guarantee: with `role: "system"` messages, or two messages of the same role in a row, it can be lower than the index in your array.

*Which entries need work?* Only the reason `prefix_binding_mismatch` is yours to fix. It comes with one of two types. With `thinking_dropped`, the block was dropped. With `thinking_mismatch_allowed`, the block failed the check, but Claude read it unchanged and it is billed; this type appears only on some models, and only where `thinking.block_binding.prefix_mismatch_behavior` is unset. The reasons `model_binding_mismatch` and `organization_binding_mismatch` aren't yours to fix. Ignore any entry whose `type` or `reason` your code doesn't recognize.